A developer at a fitness-coaching app follows a colleague's link to `platform.claude.com/data-controls/compliance` to start recording organization activity. He gets a page-not-found error. On another account the page loads, yet the toggle he was told about is missing.

For a Claude Console organization on the Claude API, both symptoms, the error and a missing **Compliance API** section, call for the same two checks:

1. Does the signed-in user have the admin role?
2. Is the organization free of a parent organization? The Compliance API is enabled at the parent level for organizations linked to one.

If both answers are yes and the section still does not appear, the organization might not be eligible for self-service enablement of the Compliance API. The next step is to contact the account team or Anthropic support at `support.claude.com`.